**Stale IDs and which setting wins**

Leftover IDs from an older copy of the app cannot steer it toward archived resources, because environment variables such as `CLAUDE_AGENT_ID`, whether set in `.env`, `.env.local` or the shell, are used only when the lockfile lacks an entry. Removing them is still recommended, to avoid confusion. The planner, environment and vault IDs come first from the lockfile that `ant apply` places next to `package.json`, loaded by `src/lib/resources.ts`. In Anthropic's road trip planner quickstart, that file is `claude-lock.json`.